**Q: I took "hooks" to mean notifications fired after Claude replies. Is that what Inference hooks in Claude Enterprise are, a kind of audit feed?**

They act earlier than that, and they can stop a request. With Inference hooks, your organization chooses an AI security server, an HTTPS service that answers allow or deny. Each item you have chosen to check is sent to that server and held until the verdict arrives, and all of this happens before Claude processes the item.

By default, the checked items are prompts and tool calls. You can also check uploaded files, along with their Microsoft Purview sensitivity labels (MIP labels), but that capability is in beta. Inference hooks are available only to Claude Enterprise organizations.